# Decision guide: picking a Claude model on Claude Platform

Four current models are available, each aimed at a different kind of work. Prices are per MTok, meaning per million tokens.

| Model | ID | Role | Input / MTok | Output / MTok |
| --- | --- | --- | --- | --- |
| Claude Fable 5.2 | `claude-fable-5-2` | Most capable | $8 | $40 |
| Claude Opus 5.6 | `claude-opus-5-6` | Complex projects | $4 | $20 |
| Claude Sonnet 5.6 | `claude-sonnet-5-6` | Everyday tasks | $2 | $10 |
| Claude Haiku 5.5 | `claude-haiku-5-5` | Fastest | From $0.10 | From $0.50 |

**No clear preference yet?** Begin with Claude Opus 5.6, the recommended starting point for most workloads. It is built for long-running agentic coding and knowledge work.

**Does the job involve demanding reasoning or long-horizon agentic work?** Choose Claude Fable 5.2. It is also the next step when your evals (tests of output quality on your own task) still fall short on Claude Opus 5.6 at higher effort.

**Is it everyday work that must be both quick and smart?** Claude Sonnet 5.6 offers the best combination of speed and intelligence.

**Are requests numerous and sensitive to delay?** Claude Haiku 5.5 targets high-volume, latency-sensitive tasks.

**Do you need images, several languages or tools?** Those needs don't narrow the list. All four models accept text and image input, produce text output, have multilingual capabilities and support tool use.

**Does your organization use zero data retention?** If so, check the data retention requirements before committing to Claude Opus 5.6 or Claude Fable 5.2.